"Runnable eval" has a concrete meaning in Step 0 of `/claude-api hillclimb`: a script, started from the command line, that exercises the Claude-powered app's flow against a fixed set of prompts and prints a score. When the developer has one, the flow asks for two details about it, namely the command that launches it and the place where it writes its per-case results.